The incident.io plugin listing on claude.com names four uses and gives an example prompt for each. For responding to an incident: "We're seeing elevated 500s on checkout. Open an incident, page the on-call, and start a timeline." For investigating: "Summarize incident INC-142: what was the impact window, what did we change, and what's still open?" The other two uses are checking on-call and escalations, illustrated with a question about who covers payments this week, and authoring response documentation, illustrated with a database failover runbook.